**Haiku model IDs in Claude Code**

`claude-haiku-5-5` and `claude-haiku-4-5-20251001` identify the two Haiku models that Claude Code supports. The first is Haiku 5.5 and the second is Haiku 4.5. Either ID can follow the `--model` flag when you start Claude Code in a terminal, which sets the model for that session only.

```bash
claude --model claude-haiku-5-5
claude --model claude-haiku-4-5-20251001
```